# Decision guide: should you change a Claude Tag setting, and where?

Claude Tag settings cover two things about Claude in Slack: whether it is on, and how it behaves, for example which instructions it follows and which model it uses. Claude Enterprise organizations can change them through the Claude Tag API (beta), which saves opening each channel in claude.ai. These questions settle what to do.

**Do you already use Terraform?** Then manage Claude Tag with Terraform rather than changing settings through direct API calls.

**Should the channel simply match everything around it?** Change nothing. A channel takes its settings by default from its Slack workspace and from the organization's Slack defaults, which an organization owner controls in claude.ai.

**Does one channel need Claude on or off?** Change the setting on that channel.

**Should a workspace's channels behave alike?** Change the setting on the workspace. It reaches every channel that has no value of its own, while a channel with its own value keeps it. For instructions there is no such override: the channel's text is added to the workspace's.

**Must each channel be approved before Claude answers in it?** This is also a job for settings. Any member can invite Claude to a public channel, so the approach is to turn Claude on in each approved channel and off by default.

**Does your Slack configuration live in a repository?** Keeping configuration in version control is another reason to adjust settings through the API, syncing them from the repository.